**Why visualization efforts get abandoned**

Projects to chart program data often end when the workload grows overwhelming and the organization gives up. For teams building dashboards with Claude, a frequent path to that outcome is taking on too much at the start. A nonprofit might set out to cover all of its programs, add sophisticated analysis and produce separate reports for each audience in one push. That attempt to visualize everything at the same time is the pitfall to avoid.